**From selfie to video: the sequence in QuickDesign's UGC workflow**

These stages follow the guidance for Claude in `avatar-edit-not-regenerate.md`, a reference file of the QuickDesign skill in the anthropics/claude-plugins-community repository. UGC means user-generated content, here an ad meant to look like a real creator's post.

1. **Choose the opening verb.** By default, any `nano-banana-2` edit destined for UGC begins with `Edit @Image1: ...` and not `Compose ...`, where `@Image1` is the creator's avatar photo.

2. **Compare settings.** If the video segment takes place in the same setting as the avatar photo, the prompt lists no scene tokens, that is, no description of walls, plants or daylight. Claude trusts the reference image to supply them.

3. **Write the body of the prompt.** The skill's multi-reference sneaker example has three parts. It opens "Edit @Image1: add a beige low-top sneaker matching @Image2 / @Image3 exactly" and says how the shoe is held. It then names what stays unchanged from `@Image1`: face, hair, outfit, jewelry, room and lighting. It closes by asking for the product's details to be replicated pixel-faithfully from `@Image2` and `@Image3`, with the words "do not invent details."

4. **Hand the image to Seedance.** The finished edit becomes Segment 1's `@Image1` for Seedance R2V (reference-to-video), which derives the first frame from it.

5. **The video inherits the look.** The skill says that a polished, AI-rendered edit, as opposed to one resembling a real creator selfie, gives the whole 12-second video that same polish and costs it its UGC authenticity.

The edit-not-regenerate rule governs steps 1 to 3, the `nano-banana-2` stage, rather than the Seedance stage. The skill's stated reason is that once Seedance runs, the aesthetic is already locked.